**I mostly use Claude Code inside VS Code. What did version 2.1.274 give me?**

Three additions stand out. After a window reload, the extension continues the step that was interrupted and labels the continuation in the chat, and the "Claude Code: Continue After Reload" setting turns this off. A new `claudeCode.lockEditorGroups` setting lets you stop Claude from locking the editor groups it opens in. The Customize menu also gained two entries, Memory and Instructions. Memory shows the auto-memory toggles, the saved memories and the memory folders, while Instructions edits the CLAUDE.md files.